**Seeing everything a Claude Tag Bundle grants**

To learn what a Claude Tag Bundle grants, a caller of Anthropic's beta Organization API reads four separate endpoints, one each for Plugins, repositories, credentials, and domains. Credentials come back with no secret in them.

```
GET /v1/organizations/claude_tag/bundles/{bundle_id}/plugins
GET /v1/organizations/claude_tag/bundles/{bundle_id}/repositories
GET /v1/organizations/claude_tag/bundles/{bundle_id}/credentials
GET /v1/organizations/claude_tag/bundles/{bundle_id}/domains
```

These are Get Bundle Plugins, Get Bundle Repositories, List Bundle Credentials, and List Bundle Domains. They are needed because Get Bundle, at `GET /v1/organizations/claude_tag/bundles/{bundle_id}`, returns the Bundle itself and leaves out its grants.